`method_refused` is the deny code that `srt-proxy`, in Anthropic's Sandbox Runtime (srt), gives with a `405` when it refuses `TRACE` and `TRACK` requests. It does so on plain HTTP and inside a terminated tunnel, without asking the decider (the process that rules on requests), because the response echoes the request and would return a decider-supplied credential to the client. In practice the `405` goes to `TRACE`. The HTTP parser of Node and of Bun 1.4 rejects `TRACK` as an unknown method, answering `400` with no deny code before any proxy code runs, and Bun 1.3 closes the connection unanswered.